**My coding assistant keeps suggesting library functions that don't exist, or ones from old versions. A coworker said to try Context7 with Claude Code. What is it supposed to fix?**

That is the problem Context7 targets. The README for the Context7 plugin, which Upstash maintains, names it as a common one for AI coding assistants: outdated training data and hallucinated APIs, meaning interfaces the assistant makes up. Context7's stated remedy is to avoid relying on stale knowledge and to fetch current documentation and code examples directly from source repositories. This is the README's own description of the product. The plugin itself is third-party and is listed in Anthropic's claude-plugins-official GitHub repository.